"We're already recognized, so the paperwork can wait." That was the view of Lin, a busy Lead of a long-running Model Context Protocol (MCP) Working Group, who kept pushing the write-up of the group's mission and scope to the bottom of her list.

The delay carried a real consequence under SEP-2149, the Process SEP on MCP group governance created 2025-01-15. Groups that existed at acceptance were grandfathered in, but they also had 8 weeks from the SEP's acceptance to produce a charter, the document describing a group's mission, scope, leadership and work. Any existing Working Group or Interest Group that did not produce one within those 8 weeks would be considered inactive and subject to retirement.

As a Lead, Lin was responsible for the draft, which had to conform to the template in Part 2 of the SEP. SEP-2149 is Final and preserved as a historical record.